SEO Toolkit & AI Visibility - Automations.app, a plugin in the Claude marketplace, is described in its listing as "Instruction-only, no built-in network client or telemetry." The same listing adds two caveats about where data can still travel. First, the user's AI host may process inputs remotely. Second, optional authorized tools may send queries, URLs or report parameters to selected providers.